Match reports for an amateur football league come from a PHP app whose club secretary already has a Google Cloud project. She asks the developer to run Claude from that project, and he wants to know which values to request from her.

Google Vertex AI is the platform that fits, and the Anthropic PHP SDK supports it with `Vertex\Client`. The client needs the `google/auth` package:

```bash
composer require google/auth
```

Its constructor is private, so it is built by the static `fromEnvironment()` method. Two named arguments go in, `region:` and `projectId:`:

```php
use Anthropic\Vertex;

$client = Vertex\Client::fromEnvironment(
    region: 'global',
    projectId: 'my-project-id',
);
```

The import line names the namespace `Anthropic\Vertex`, which is why the class is written as `Vertex\Client`. The developer replaces `'my-project-id'` with the ID of the league's project.